**Q: We run our self-hosted runners with `--trust-workspace false`, and our repos define hooks that block certain tool calls. Do those hooks protect us?**

Not from the repository. On a Claude Code self-hosted runner, `--trust-workspace false` ignores a repository's hooks, so a hook that blocks tool calls is ignored if it's defined only there.

Before updating runners to v2.1.345 or later, add those blocking hooks to managed settings. Put them in the runner image's managed settings file, and if your organization also has server-managed settings, add them there as well. Make this change as part of the preparation, after trying the update on one runner in a test environment and before updating the rest. Self-hosted environments are in public beta on Team and Enterprise plans.